From a terminal, a quick check on the size of `CLAUDE.md` in Claude tokens looks like this:

```sh
ant messages count-tokens --model claude-opus-5-6 \
  --message '{role: user, content: "@./CLAUDE.md"}' \
  --transform input_tokens -r
```

The file is referenced inside the message content as `@./CLAUDE.md`, an `@` followed by the path. The count applies to `claude-opus-5-6`, and since token counts are model-specific, `--model` should carry the ID planned for inference. The tool is the `ant` CLI, and the command is `ant messages count-tokens`.